**Could a stray click disconnect GitHub for our whole organization in Claude Tag?**

*I'm an admin and those Connect all and Disconnect buttons on our GitHub installation make me nervous. Is there anything between my mouse and an org-wide change?*

There is a confirmation step. The Claude Code 2.1.269 release of September 11, 2026 added a confirmation dialog to Claude Tag admin settings. It appears before either of the two actions you named, Connect all and Disconnect, when you use them on a GitHub installation. The dialog was added to guard against accidental organization-wide changes, so a single misplaced click on either button brings up the confirmation first.